# Four ways Claude Code reports broken configuration

Claude Code keeps its configuration in strict JSON, and at the start of an interactive session it reports broken JSON and some invalid values. The report depends on which file is at fault and how much of it failed.

A **Settings Error** concerns a user file (`~/.claude/settings.json`), a shared project file (`.claude/settings.json`) or a project local file (`.claude/settings.local.json`). It appears when the JSON is invalid or when the schema rejects a value. The interactive session opens with a dialog that offers three paths: repair the file with Claude's help, exit, or carry on without the broken settings.

A **Settings Warning** is narrower. Only single entries have failed, a malformed permission rule or an unrecognized hook event name being typical cases. Claude Code passes over those values, and everything else in the file still applies.

**Managed settings**, the settings that an organization deploys to its members, are treated differently. When they contain invalid entries, Claude Code goes on enforcing the remainder, and certain keys revert to a stricter value until the entries are corrected. A managed settings document that is not valid JSON at all is a separate case with its own handling.

A **Configuration error** means that `~/.claude.json` cannot be parsed. This is the file where the `/config` menu saves the global config options, and it is distinct from `~/.claude/settings.json`. Claude Code preserves the damaged contents by copying the file to `~/.claude/backups/.claude.json.corrupted.<timestamp>`.